**Forty support tickets, or one enormous manual**

An agent asked to go through forty unrelated tickets and summarize the themes has work that splits into parts with no dependence on each other. An agent whose next step is to read a manual long enough to use up its context has a different problem with the same remedy. In Claude Managed Agents (beta), both should leave the single long loop and use a multiagent session, in which a coordinator passes pieces to other agents.